Two runs of the same program can print differently worded test reports, and both can be correct. With Anthropic's async tool loop tutorial for the Claude Messages API, `claude-opus-5-6` typically starts the tests, may first say that they are running, and names the failing test, such as `test_login`, once the result is in. Between those steps it calls `wait` or ends its turn, and either choice works with the loop. The delay before the report comes from a 10-second sleep in the stand-in tool, `run_tests`.